Stacks of changes are held to a strict standard in a measured latency search on a Claude API workload: one counts only after that exact configuration has been measured. The reason is that a gain measured on one Claude model is no more than an estimate for another. A set of changes that were each timed on the baseline's model, the current setup, has to be run on a different model's configuration before its numbers count there.